**Changing a service account's role in a workspace**

When a service account already belongs to a workspace as an explicit member and needs a different role there, such as moving from `workspace_user` to `workspace_developer`, the change takes one Claude API call. Send a POST request to the path below, filling in the two IDs:

```
POST /v1/organizations/workspaces/{workspace_id}/service_accounts/{service_account_id}
```

This operation is named Update Service Account Workspace Member. It needs an `org:admin` OAuth access token and refuses Admin API keys.